**Answering a weather tool call from a Managed Agents session**

A custom weather tool has produced a forecast, and the agent's session needs it. In the beta Claude Managed Agents API, the reply names the call being answered with `custom_tool_use_id`, wraps the forecast in a text block within `content`, and includes the boolean `is_error`. The event type that carries these fields is `user.custom_tool_result`.

```json
{
  "type": "user.custom_tool_result",
  "custom_tool_use_id": "sevt_abc123",
  "content": [{ "type": "text", "text": "Light rain until noon." }],
  "is_error": false
}
```